When a team using Claude Tag wants to adjust how Claude works in its channels, one route is to refine Claude's work rather than accept it as it stands. The tools for that refinement are memory and instructions. Learners find them in Claude Academy, in the course "Introduction to Claude Tag", as the first of three lessons about shaping Claude's behavior in a team's channels.